`@anthropic-ai/bedrock-sdk` version 1.1.0 was released on 2026-10-22, a day after version 1.0.0. This release of Anthropic's TypeScript SDK for Amazon Bedrock added support for message threads, which was the single feature listed for it. TypeScript code that depends on message threads through this package requires 1.1.0 or a later version.